**How do I get the events for one thread in a session on Amazon Bedrock?**

Use the List Session Thread Events endpoint from the Claude API's beta reference for Amazon Bedrock. It is a GET request whose path carries two identifiers, `session_id` for the session and `thread_id` for the thread within that session:

```
GET /anthropic/v1/sessions/{session_id}/threads/{thread_id}/events
```

The call lists that thread's events. When you process the list, keep in mind that the result of a built-in tool call can show up as a `user.tool_result` event or as an `agent.tool_result` event, so your code should handle both types.